An HTTP 401 from a backend built on the Zoom plugin's in-client OAuth example (anthropics/knowledge-work-plugins, `zoom-apps-sdk` skill) can be told apart by its JSON body. The body `{ error: 'Not authorized' }` means the session holds no tokens, that is, `req.session.tokens` is missing. A body of `{ error: 'Token refresh failed' }` means tokens existed, but `refreshTokens(req)`, the helper that requests new ones from Zoom, threw an error. Both responses come from the token-refresh middleware `ensureAuthorized(req, res, next)`.

```javascript
// No tokens in the session
return res.status(401).json({ error: 'Not authorized' });

// refreshTokens(req) threw
return res.status(401).json({ error: 'Token refresh failed' });
```